**Who actually makes the Context7 plugin for Claude Code? It's in an Anthropic repo, so I assumed Anthropic wrote it.**

Anthropic didn't write it. Context7 is a third-party plugin maintained by Upstash. It sits in the `external_plugins/context7` folder of Anthropic's claude-plugins-official GitHub repository, and `/external_plugins` holds third-party plugins, along with Anthropic's channel plugins, while Anthropic's internal plugins are in `/plugins`. The source code and the full plugin, which includes skills, agents and commands, are in Upstash's own GitHub repository, upstash/context7. Anthropic's repository warns users to make sure they trust a plugin before installing, updating or using it, since Anthropic does not control what MCP servers, files or other software plugins include.